An engineer at a game studio wrote a script that turns Slack assistant configuration changes into a weekly digest. It crashes on `is_virtual`, a value that matches none of the settings she knows.

No setting has that name. In the Activity Feed, Claude Tag's `ccr_agent_updated` event can include `is_virtual` in `updated_fields` next to the settings that changed. It signals that before her API request, no one had stored a setting or attached a Bundle (a set of instructions, repositories, plugins and credentials) to that channel or workspace.

She can expect it for a channel that was set up without settings, for instance when Claude was first used there, when a person added Claude, or through the API. It also shows up for a workspace where Claude was never used, except when connecting its Enterprise Grid set the workspace up.

The Claude Tag API is in beta and limited to Claude Enterprise organizations.